Two colleagues at a hiking-trail maps company are talking past each other. One says to open "Security Center", and the other, scanning the claude.ai settings menu for those words, says no such item is listed. They want a link for the team wiki that ends the confusion.

Both names point to one page. The menu item under **Organization settings** in claude.ai is **Security posture**, and it opens a page headed **Security Center**. The address for the wiki is:

```
https://claude.ai/admin-settings/security-center
```

The link works only for members with access. That means an **Owner**, a **Primary owner**, or a member of role type **Custom** whose custom role has **Owner access**, **Can manage**, or **Can view**, with the role held in the organization itself. Security posture must also be available to the organization. A member whose roles give none of this access cannot see the page.